Parts of a file that the app never displays can reach your AI security server when Inference hooks (Claude Enterprise) include entire files in file frames, which happens where the upload route can send them. This option of the beta file checks suits only a server that needs the bytes. That server should accept request bodies up to 64 MiB; otherwise, reduce **Largest file size (MB)** until frames fit. The option is **Send file content**. Disabling **Check files** disables it too and ends the size limit, and re-enabling **Check files** doesn't restore it.